# Five mistaken assumptions about upgrading self-hosted Claude Managed Agents

**"Helm succeeded, so the new version is live."** On Kubernetes, a success message doesn't prove that. If a values file sets `image.tag`, `image.reference` or `image.references` and still names the previous build, the old images keep running. Update those keys in every copied values file that has them.

**"Once the new images are pushed, the registry can be pruned."** A Kubernetes upgrade builds and pushes images from the new archive, tagged with the new release number. The old sandbox image has to remain alongside them, as some sessions that already exist still rely on it.

**"My shell's API key has nothing to do with the server."** With Docker Compose it does. Compose passes the values of three variables to the server, and the server makes model calls with them. Clear them in the terminal where Compose commands run:

```bash
unset ANTHROPIC_BASE_URL ANTHROPIC_API_KEY ANTHROPIC_AUTH_TOKEN
```

**"Copying my edited files over is the safest way to keep my changes."** On Docker Compose, `.env`, `compose.config.yaml` and files you added yourself are copied to the new Compose directory, and relative paths in your own Compose files need rechecking. Any other file that shipped in the old archive is different. Copying it would discard what the new release changed, so redo your edits in the new version.

**"Every release needs a backup and a long checklist."** A patch release, in which just the third number moves, carries no database migration. The backup and the per-release "From" change lists are unnecessary for it, and Kubernetes servers can remain up.